**EFS service accounts and VPC Service Controls perimeters**

The Enterprise Frontier Safeguards (EFS) service accounts must be allowed by any VPC Service Controls perimeter that a platform uses with EFS on Claude Models on Google Cloud (Google managed). A platform can find these accounts in `cms-setup/accounts.tf`, a file in the EFS Terraform module. They also appear in two sets of setup commands: those that link a Google Cloud project and those that give access to the encryption key. EFS is in beta.